# Troubleshooting: no Claude Cowork activity in the EDR console

**Symptom:** You configured an endpoint detection and response (EDR) sensor for the virtual machine (VM) that Claude Cowork uses on a user's computer (beta, Team and Enterprise plans), but the console shows nothing from the VM.

**The session ran in the cloud.** Cloud Cowork sessions run on Anthropic's servers, where a sensor can't be installed. The integration reaches only the VM on the user's own computer.

**The VM hasn't started, or it started earlier.** It launches the first time something needs it, typically when the user opens Cowork, and stays up until Claude quits or the user signs out. Claude Desktop copies and checks the sensor package when the VM starts, and the install script runs at most once per start.

**The setting is missing.** Without it, nothing is installed. Look at your device management: an MDM tool on macOS, or registry policy on Windows through something like Group Policy or Intune. Compare the deployment with your vendor's own files and instructions.

**The signature doesn't match.** Claude Desktop verifies the package against the approved key of the vendor you named, and Claude runs the install script only if the signature is valid.

**The computer misses a requirement.**

| Platform | Requirement |
|---|---|
| macOS | Claude Desktop 4.4212.0 or later |
| Windows 10 or 11 | The .msix build of Claude Desktop, 4.4212.0 or later, with hardware virtualization and the Virtual Machine Platform feature turned on |